The datapack-builder skill in Anthropic's Investment Banking plugin sets five format rules for the Historical Financials tab, the income statement sheet of its Excel data pack. Years run across as columns in text format, such as 2020, 2021, 2022. Units, either $ millions or $ thousands, are specified clearly at the top. All financial data uses accounting format. All numbers are right-aligned. Subtotals have a single underline above them, and net income has a double underline below it.